What saves the most time in a data-domain reference file, according to the tips in Anthropic's Data Analyst plugin, is the list of pitfalls: "Document the gotchas prominently - These save the most time." Pitfalls are numbered and explained, and an entry can show a line marked "Wrong" holding `[INCORRECT_APPROACH]` next to a line marked "Right" holding `[CORRECT_APPROACH]`. The data-context-extractor skill's domain template gathers these entries under the heading Common Gotchas.